**Refusing an agent without designing a new error body**

Your authorization server may decide that an agent gets no token, for instance because the JWT's `typ` header isn't `oauth-wag+jwt` or the caller isn't allowed the scopes requested. With workload authorization grants in Claude Managed Agents (in beta, available by request), the refusal needs nothing specific to Anthropic. Any failed check on the grant is answered in the usual OAuth way, with a standard error such as `invalid_grant` or `invalid_scope`.